**Worked example: preparing a Claude Enterprise security report for auditors**

Priya is an Owner in a Claude Enterprise organization. She wants to share with auditors a PDF showing how the organization's Claude settings line up with Anthropic's recommended configuration. The security center produces that report.

She begins in a web browser, because that is where the report is downloaded. From her account menu in Claude she chooses "Organization settings," then selects "Security posture," which opens the security center.

Some controls concern settings in the company's device management tool and network proxy, which the security center can't check. For these she uses attestation, the feature for confirming a control by hand. She records the current state of each one, accepts a risk on one control, and flags an issue on another, all from the same place. The security center now shows that she attested and when she did it.

Next she selects "Download report" and saves the result as a PDF. The report marks which controls were checked automatically and which an Owner confirmed, so her attestations stay distinct from the automated results.

Her cover note describes the document accurately: "This report compares our settings with Anthropic's recommended configuration. It is guidance, not a guarantee, and it isn't a security certification." The same limit applies to the security center page itself, which also labels automatic results separately from manually confirmed controls.